Which API paths carry the "not eligible" status for zero data retention (ZDR) and HIPAA when agents run on Claude Platform? The paths for agents, sessions and environments all do. ZDR eligibility is absent except for self-hosted Managed Agents under Legacy ZDR, and HIPAA eligibility is absent for every sub-feature. Written out, the endpoints of Claude Managed Agents (beta) covered by this are `/v1/agents`, `/v1/sessions` and `/v1/environments`.